# Briefing: the raw audio example in the Zoom plugin for Claude

**The plugin.** Anthropic's knowledge-work-plugins repository on GitHub includes a partner-built Zoom plugin under `partner-built/zoom-plugin`. According to its README, the plugin helps choose the right Zoom surface, shape implementations, debug failures and route into the right Zoom references without making the user read the whole doc tree first.

**The example.** One of those references is `raw-audio-capture.md`, kept in `skills/video-sdk/linux/examples/` and headed "Raw Audio Capture (Linux)". It is a brief note on when the pattern applies to Video SDK work on Linux, and it presents raw audio capture as a minimal starting point for capturing audio and analyzing it downstream, meaning in later processing steps.

**The three named needs.** The note tells developers to reach for raw audio capture when they need transcription, diarization or audio analytics. Transcription converts spoken words to text, diarization divides audio according to which person is speaking, and audio analytics covers analysis of the captured sound.

**Installing the plugin.** The README says to install the plugin's directory as a local Claude plugin. Its manifest is `.claude-plugin/plugin.json`, and its bundled Zoom MCP (Model Context Protocol) connectors are defined in `.mcp.json`. Before the bundled MCP servers are used, bearer tokens must be exported for the Zoom surfaces that Claude should use:

```bash
export ZOOM_MCP_ACCESS_TOKEN="your_zoom_user_oauth_access_token"
export ZOOM_DOCS_MCP_ACCESS_TOKEN="your_zoom_docs_mcp_access_token"
export ZOOM_WHITEBOARD_MCP_ACCESS_TOKEN="your_zoom_user_oauth_access_token"
```

**A related workflow.** For authentication decisions, the plugin offers `/setup-zoom-oauth`, a slash workflow for choosing the auth model, scopes and redirect flow for a Zoom app.